`recalc.py` is the recalculation script of the xlsx skill in Anthropic's anthropics/skills repository. It is run with a path relative to the skill's directory:

```bash
python scripts/recalc.py output.xlsx [timeout_seconds]   # default 30
```

The optional second argument sets the timeout in seconds, with 30 as the default. LibreOffice computes the formulas on a copy of the workbook, and only their values are written into the user's file.